Claude's lessons.md file is a journal the agent keeps for itself in Anthropic's CI on-call setup, and it is distinct from what people read at handoff. Sachin Malhotra's August 18, 2026 article says the Continuous Integration team also wants handoff reports for humans every Monday. Claude produces daily and weekly summaries so that one member of the team can pick up where another left off.